**Controlling registration of the `claude-cli://` handler**

Claude Code deep links use the `claude-cli://` scheme, for which Claude Code registers a protocol handler. Two changes to that registration shipped on March 25, 2026, in version 2.1.83. On Linux, the registration step started honoring `XDG_DATA_HOME`. For anyone who did not want the handler registered at all, a new setting blocked it: `disableDeepLinkRegistration`.